**Claude Code 2.1.113 and the native binary**

Claude Code 2.1.113 changed what the command-line interface (CLI) launches. Instead of running bundled JavaScript, the CLI spawns a native Claude Code binary. That binary is delivered through a per-platform optional dependency. Anthropic's changelog lists this as the first entry for the release.